**Reading the output of a remote MCP tool**

After a tool on a remote Model Context Protocol (MCP) server runs through the Claude API's beta MCP connector, its output appears in the Messages API response as a `content` array. Text output arrives as `text` blocks, and a request that gets images from MCP tools can also receive `image` blocks there. Next to the array sit a boolean `is_error` and a `tool_use_id`, which pairs the output with the `mcp_tool_use` call block carrying the same `id`. The block that wraps these fields has the type `mcp_tool_result`.